**Delete Plugin (Claude API, beta)**

Delete Plugin is the Claude API's beta endpoint that permanently deletes a Plugin and every version it holds, exactly as when an administrator deletes it in claude.ai. The Plugin may belong to the organization or to a member, including a member who has since left the organization. Anthropic's documentation warns: "Do not delete a Plugin only because your pipeline did not create it: a member or an administrator might have added it in claude.ai."

```http
DELETE /v1/organizations/plugins/{plugin_id}
```